### Two ways a streamed tool input can come back incomplete

An application receives a parsed tool input from the Claude API's Python SDK, yet part of it is missing. One cause is that the turn ran out of tokens, and the SDK's tolerant parser returned a partial object; the turn's `stop_reason` equals `"max_tokens"` in that case. The other cause is malformed JSON, which the parser may cut short silently; validating the parsed input ahead of tool execution exposes it. Both need client-side checks when a tool has `eager_input_streaming` turned on, because that setting ends server-side validation of the input.